**My script stops sessions on our standalone workers by calling `api.anthropic.com`. Fine to reuse during a self-hosted Claude Managed Agents upgrade?**

Not as written. For workers that run outside the sandbox chart (Kubernetes) or outside the stack (Docker Compose), the requests that gracefully stop each session must go to your own server, not to `api.anthropic.com`. Change the script's target first.

Do this after your clients have stopped sending messages and no session is running, while your server is still up. Then wait until no work item is `stopping` before moving on. The next step is stopping the dispatcher on Kubernetes, or waiting for idle sandboxes to save their memory store files on Docker Compose.